**New hire group needs a plugin, but our key is unavailable. Blocked?**

*I'm fairly new to admin work. Plugin uploads through the Plugins API are failing because our Claude Enterprise customer-managed encryption key is down, so I figured granting access would fail too.*

It isn't blocked. Installation settings, which control who can use an organization-owned plugin for the whole organization or for one group, work normally while the key is unavailable. You can read, set, and remove them:

```
GET    /v1/organizations/plugins/{plugin_id}/installation_settings
POST   /v1/organizations/plugins/{plugin_id}/installation_settings/{target}
DELETE /v1/organizations/plugins/{plugin_id}/installation_settings/{target}
```

The requests refused with `400` during the outage are different ones: archive downloads, plugin creates, version creates, and served-version changes. Deleting a library-marketplace plugin can also be refused with `400 cmek_key_disabled`.